**Is anything goes with Claude Tag Bundles, or are there constraints I should design around?**

*Sketching an internal tool that manages Claude's access in Slack.*

There are constraints. Bundles, the named sets of access that you attach to Slack channels or workspaces, have rules and limits in three areas:

- **Attachment rules** govern attaching a Bundle. For example, attaching it again in the same place returns the existing Bundle target, which is the record of that attachment.
- **Text rules** apply to text that you send. New instructions must follow the rules for Bundle instructions.
- **Bundles that you can't change** through the API have their contents edited in claude.ai.

The Claude Tag Bundle rules and limits reference covers all three. The Claude Tag API is in beta, for Claude Enterprise organizations only.